# Worked example: "fix the failing tests" in Claude Code

A developer opens Claude Code and types one request:

```text
fix the failing tests
```

The prompt names no tools. Claude picks them from the request and from what each step reveals. One possible sequence follows, labeled with the phases of the agentic loop (gather context, take action, verify results), the cycle that Claude Code repeats until a task is complete.

| Step | What Claude might do | Phase |
| - | - | - |
| 1 | Run the test suite to see what fails | Gather context |
| 2 | Read the error output | Gather context |
| 3 | Search for the relevant source files | Gather context |
| 4 | Read those files to understand the code | Gather context |
| 5 | Edit the files to fix the issue | Take action |
| 6 | Run the tests again | Verify results |

The labels are approximate, since the phases blend together.

Claude Code's built-in tools generally fall into five categories, and this run draws on three. Running tests belongs to **execution**, along with shell commands, starting servers and git. Locating source files is **search**, which finds files by pattern, matches content with regex and explores codebases. Reading and editing are **file operations**, which also include creating, renaming and reorganizing files. The other two categories are **web** (searching the web, fetching documentation, looking up error messages) and **code intelligence** (type errors, definitions and references, which require code intelligence plugins). Separate tools handle orchestration, such as spawning subagents or asking the developer a question.

Suppose the developer sees at step 4 that Claude is reading the wrong module. Waiting for step 6 is unnecessary. The user can interrupt at any point to steer Claude elsewhere, add context, or ask for a different approach.